The `morning-plant-pulse` skill in Claude for Manufacturing tells Claude to run even when an export did not land. In that case Claude marks the stored record for the production day `data_complete: false` and shows the gap both at the top of the page and in the trend. The gap is never shown as a zero. The skill also asks no questions during a run, and its stated reason is: "There is nobody there at 4am".